Yusuf is writing the storage layer for a command-line agent that connects to Model Context Protocol (MCP) servers. He has each result's lifetime in milliseconds but is unsure when the clock starts and what to do once it runs out.

The MCP specification version 2026-07-28 spells out the calculation. The client records the local time at which the response was received, called `t_received`. The response counts as fresh while this holds:

```
now < t_received + ttlMs
```

Here `ttlMs` is the time-to-live hint that the server put on the result. With `ttlMs: 300000`, a `tools/list` response received at 10:00 stays fresh until 10:05. Once the TTL expires, the response is stale and the client should re-fetch it on next access. Yusuf stores `t_received` alongside each cached result and runs the comparison whenever the agent needs the data.